A product manager writes clear, detailed tickets and then watches them wait in a queue. Reading about companies that build with Claude, he wants to know whether anyone has connected the ticket directly to the finished feature.

etoro has a system for this, called AutoBuilder. Anthropic's case study of etoro, a social trading and investing platform used across 75 countries, says AutoBuilder takes a Jira ticket to a shipped feature. The starting input is the ticket, and the end point is the feature in users' hands. The case study presents AutoBuilder alongside a second system, AutoFix, which handles bugs in etoro's new mobile app, as evidence that AI now sits at the center of how fixes reach etoro's traders. The same account says that code at etoro merges through human review.